**Q: We have to run some checks on people before we know whether they can join our trial. How does the NIH/FDA template in Anthropic's clinical-trial-protocol skill want that handled?**

Those checks are screening, and the NIH/FDA protocol template in the clinical-trial-protocol skill (anthropics/healthcare repository) covers them in its eligibility-criteria guidelines under Section 5, Study Population. If participants require screening, the template gives two instructions. First, distinguish between screening participants and enrolling participants. Second, determine whether the screening procedures will be performed under a separate screening consent form. The template frames the separate form as something to decide for your trial, and both instructions apply only when screening is required.